A web developer at a small nonprofit wants to follow a set of online talks about AI-assisted coding, but her calendar is full of meetings. She does not want to fill out a form for each talk, and she expects to miss some of them.

Neither problem applies to Anthropic's Claude Code webinar series. One registration is enough: Anthropic adds the registrant to every session. In Anthropic's words, "Register once and we'll add you to every session." Recordings will be shared as well, so a person who cannot attend live can still see the material. She signs up a single time, joins the sessions that fit her schedule, and watches the shared recordings for the ones that clash with her meetings.